# Troubleshooting: mouse wheel problems in Claude Code fullscreen rendering

These entries apply to fullscreen rendering, the research-preview renderer of the Claude Code CLI (`/tui fullscreen`).

**The wheel does nothing in iTerm2, but `PgUp` and `PgDn` work.** Wheel scrolling depends on the terminal forwarding mouse events, which iTerm2 controls per profile. Open Settings → Profiles → Terminal and turn on Enable mouse reporting. Click-to-expand and text selection need that setting as well.

**The wheel works but feels slow.** Your terminal may emit a single scroll event for each physical notch, as the VS Code integrated terminal does. Ghostty, and iTerm2 with faster scrolling enabled, amplify wheel events themselves. Claude Code has no way to detect which kind it is running in, so adjust the speed yourself with `/scroll-speed`. Scroll with the dialog open to feel each change at once; `←` and `→` adjust, `r` restores the auto-detected default, and `Enter` saves. Steps are whole numbers up to 10, with quarter steps down to 0.25 where the terminal supports finer control. The JetBrains IDE terminal doesn't offer this command.

**The dialog shows 10, though you set a higher speed.** `/scroll-speed` writes the same value as the `CLAUDE_CODE_SCROLL_SPEED` environment variable and stores it in `~/.claude/settings.json`. Its ceiling is 10, so a larger value from the variable displays as 10, and saving persists 10.

**A hint appears on your first scroll in a JetBrains IDE.** The 2025.2 terminal has scroll-wheel bugs that generate stray arrow keys and events in the wrong direction. Claude Code detects and mitigates them automatically at runtime. Version 2025.3 or later scrolls best.